A script that provisions agents for a beekeeping supply shop's advice service works on the staging server and fails in production. The response is a `400` error that includes `this server runs no workflows`. The agent is being created with this multiagent configuration:

```json
{ "type": "multiagent_20261001", "workflows": { "type": "enabled" } }
```

On self-hosted Claude Managed Agents, that error shows that dynamic workflows are turned off on the server. Dynamic workflows are the beta feature in which an agent writes a script that starts many agents. They are on by default, and setting `enabled: false` under `workflows:` in the settings file turns them off.

The same request is also the way to check a deliberate shutdown: after applying that setting, try to create such an agent and expect this error.